Why does a Swift app get Claude's structured outputs through `@Generable` but no way to submit a batch? The first feature has a form in Apple's framework and the second has none. That test decides everything Claude for Foundation Models exposes: this beta package surfaces the part of the Messages API that Apple's Foundation Models provider protocol is able to describe and omits the rest. It is not a general-purpose Messages API client, and the Client SDKs give direct Messages API access in other languages.